Two developers at an agency are starting Model Context Protocol (MCP) servers for a corporate client whose staff must get in through the company login. Both were about to write the token-checking logic themselves.

A server framework may already cover it. In the MCP Enterprise-Managed Authorization extension, the company's identity provider issues an ID-JAG (Identity Assertion JWT Authorization Grant), and the server side accepts it and returns an access token. Frameworks that accept ID-JAGs include these two:

- Cloudflare's `workers-oauth-provider`, through its `enterpriseManagedAuthorization` option, which exists since version 0.7.0 and is experimental.
- FastMCP 4.0 and later, where the support is in beta.

The developer using Cloudflare's library needs 0.7.0 or later and that option, and the FastMCP developer needs 4.0 or later. They tell the client about the experimental and beta labels before committing to either one.